**Creating the GitLab personal access token for Claude Tag**

The personal access token is the credential that Claude Tag's GitLab connector uses, and it begins with `glpat-`. Where it is created depends on the type of account. For a GitLab.com service account, the token comes from the group's service account settings or through the API. For a regular user serving as Claude's bot account, an admin signs in as that user and creates the token from its profile.